`credit_curve` is the tool called in step six of the `/analyze-bond-basis` command, which belongs to the LSEG Financial Analytics Plugin in Anthropic's anthropics/financial-services repository. Its role in the bond futures basis analysis is to provide sovereign credit context. The command tells Claude to call it for the relevant sovereign and gives two examples: "DE" for the Bund and "US" for a Treasury future.